**Q: A mod failed `claude plugin validate`. I assume Claude Code won't load it anyway, so does the failure matter?**

It matters. Some validation failures don't stop a mod from loading, so a failing mod could still run its code inside Claude Code with the user's permissions. Don't approve a mod that fails the command.

Run the check on Claude Code v2.1.323 or later. In those versions a long list continues on additional lines that carry the same label, so a mod can have several `hooks:` lines, naming the events it receives, and several `calls:` lines, naming the mods API methods it uses. Read every one of them before deciding.

```bash
claude plugin validate ./some-mod
```